**Q: My Claude Code subagent needs Bash, but I don't want it running certain commands. The `tools` field seems all-or-nothing. What else is there?**

Use a `PreToolUse` hook, which is meant for cases where the `tools` frontmatter field is too coarse. A line such as `tools: Bash` grants the tool. A `PreToolUse` hook runs a script of yours before the tool call, and the script can inspect the specific command and block it.

The example `db-reader` subagent works this way. It is allowed Bash, and a hook matched to `"Bash"` rejects commands containing common SQL write keywords. The check is only as thorough as the script behind it. In that example, writes that use none of the keywords still get through, which is why the subagent should connect with a read-only database user.